Unless Anthropic permits a company to check eligibility itself, every customer of certain products has to apply for Enterprise Frontier Safeguards (EFS, beta) or for Legacy zero data retention (Legacy ZDR). The company's own EFS application handles its internal use, plus externally used products outside this category, which get a single user profile for the whole application. The excluded category is products built on Claude where outsiders prompt the model and receive open-ended responses, called promptable offerings.